Every tool in a logistics analyst's MCP server opens its own database connection and reloads the same configuration. She wants both set up once at startup, kept across requests, and the connection closed when the server stops.

Lifespan management does this in FastMCP, the high-level framework of the MCP Python SDK, as the Python guide in Anthropic's mcp-builder skill demonstrates. A function decorated with `@asynccontextmanager` from `contextlib` creates the shared items and yields them as a dict. The code after `yield` runs as cleanup on shutdown:

```python
from contextlib import asynccontextmanager

@asynccontextmanager
async def app_lifespan():
    db = await connect_to_database()
    config = load_configuration()

    yield {"db": db, "config": config}

    await db.close()

mcp = FastMCP("example_mcp", lifespan=app_lifespan)
```

Passing the function as `lifespan=app_lifespan` registers it with the server. The yielded `db` and `config` are then available to all tools for the server's lifetime.